An administrator at a university sees Claude Code refusals arriving in her telemetry backend, and many are flagged as having a known reason, yet the reason itself is missing from the record. The machines run a mix of Claude Code versions.

The missing field is `category` on the OpenTelemetry event `claude_code.api_refusal`, which Claude Code logs when a request returns `stop_reason: "refusal"`. Some sessions send `category` only when the environment variable `OTEL_LOG_TOOL_DETAILS=1` is set. Before Claude Code v2.1.341, every session requires it. For her mixed fleet, she adds it to the telemetry settings:

```bash
export CLAUDE_CODE_ENABLE_TELEMETRY=1
export OTEL_LOGS_EXPORTER=otlp
export OTEL_LOG_TOOL_DETAILS=1
```

Even then, `category` appears only when `has_category` is `true`. The variable affects other events too: tool result events gain `tool_parameters`, `tool_input` and full `error` messages when it is set.